**When reordering is refused but mode changes succeed**

A Claude Enterprise organization may find that the beta Claude Code Managed Settings API rejects reordering of RBAC Groups, creation or deletion of group settings, and creation or clearing of the default, while mode changes go through. The exception is a mode change that needs to copy the organization settings into a new default, which is blocked as well. The cause is the cap on stored versions of settings documents. Neither the API nor claude.ai can reduce that count, so the organization should contact support. The HTTP 400 error code is `settings_history_limit_exceeded`.